The List Federation Rule Workspaces endpoint of the Claude API (beta, `GET /v1/organizations/federation_rules/{federation_rule_id}/workspaces`) reports explicit per-workspace enablements and nothing else. Two other ways a federation rule can be tied to workspaces fall outside its results: the `applies_to_all_workspaces` field and the legacy single `workspace_id` field. For a rule that uses either one, read that field on the federation rule itself.